**What does "structured site autonomy" mean at YMCA South Australia? It lets center managers work up ideas with Claude before head office gets involved, right?**

That is the idea. Anthropic's case study describes structured site autonomy as an emerging use case at YMCA South Australia. Custom Claude skills, which encode the organization's knowledge and procedures, let center managers flesh out new program concepts independently. Managers can review financials, check organizational alignment and develop rough ideas into well-structured proposals. The case study specifies that this happens without corporate services involvement at the ideation stage.